Three teams at a manufacturer each run their own script against the company's Claude plugins: one pulls release histories, one makes other read calls, and one sends validation requests. The lead of the first team assumes her script has a request allowance all to itself and schedules it at full speed.

In the Claude Plugins API, List Plugin Versions (`GET /v1/organizations/plugins/{plugin_id}/versions`) is limited to 300 requests per minute, and the limit is counted per organization: the one the key was created in, or the parent organization if the key has no organization of its own. All Plugins API `GET` requests and validation requests share that same allowance. With keys created in one organization, the three scripts together must stay within 300 per minute.

The Plugins API is for Claude Enterprise organizations only, excluding Claude Platform (Claude Console) organizations and those with HIPAA readiness enabled.